**Text or base64: how `ant` encodes an inlined file**

Binary content such as a PDF needs no manual base64 step when it goes to the Claude API through Anthropic's `ant` CLI. If an `@path` string in a stdin body or structured flag value names a binary file, the tool encodes it as base64 on its own. A developer who wants to choose the encoding explicitly can override that automatic handling. To get base64, start the reference with `@data://`; to get plain text, start it with `@file://`.